Reference types in Claude's mid-conversation tool changes (a Messages API beta) each take their own fields. They fill the `tool` field of a `tool_addition` or `tool_removal` block, which offers or withdraws tools from a `role: "system"` message.

| Type | Fields | Points to |
| --- | --- | --- |
| `tool_reference` | `name` | A tool declared in `tools` |
| `mcp_tool_reference` | `server_name`, `name` | One MCP connector tool |
| `mcp_toolset_reference` | `server_name` | A whole MCP toolset |

For a declared weather tool, the reference is `{"type": "tool_reference", "name": "get_weather"}`. A beta header must accompany the request.